A grant-writing assistant for small nonprofits checks funder rules, drafts sections and revises them in a loop. Wanting applications finished sooner, the developer lists experiments that all ask Claude to do less than it does by default.

The list is missing a direction. Effort, the Claude API setting for how many tokens the model spends, should be swept above the model's default as well as below it, limited to the levels the model accepts with the request's `thinking` setting. In a loop, the level usually changes the number of calls too, so only the eval shows which level finishes soonest.

A higher level is a paid lever. The amount it adds per application counts against the team's cost limit, so the developer records cost per task for that level and weighs it against any seconds gained.